The error log of a trivia-game studio's deployment pipeline shows a 400 from the step that links its Google Cloud Storage bucket to a new Claude workspace. The bucket was activated earlier as customer-owned storage for Enterprise Frontier Safeguards (beta). In the Admin API response, `error.details.error_code` is `storage_verification_failed`, and `error.details.failed_checks` contains an `encryption` check.

This combination points to one cause: the bucket's default key is no longer the key it had at activation. Anthropic compares the two on each attach to a workspace, and the setup file is what set the original key.

To clear it, apply again from the same folder with the same values, check that the plan destroys nothing, and send the attach request again. Keep the other key enabled, since objects written under it stay encrypted with it.